**Arguments for the Go streaming tool runner**

What types does the streaming tool runner's constructor want? Anthropic Go SDK.

**Answer:** `client.Beta.Messages.NewToolRunnerStreaming` takes two arguments: the tools and an `anthropic.BetaToolRunnerParams` struct. It creates the beta runner that streams Claude's messages and runs their tool calls for you.

```go
runner := client.Beta.Messages.NewToolRunnerStreaming(tools, anthropic.BetaToolRunnerParams{BetaMessageNewParams: params, MaxIterations: 5})
```

The first argument, `tools`, is a `[]anthropic.BetaTool`. Inside the struct, the `BetaMessageNewParams` field holds your request, and `params` has the type of that same name, `BetaMessageNewParams`. Watch the `Beta` prefix: this is a different type name from the `anthropic.MessageNewParams` passed to `client.Messages.NewStreaming`. The example also sets `MaxIterations` to 5. The context is not a constructor argument, and you supply it later when calling `runner.AllStreaming(ctx)`.